An accountant who keeps books in freee for several client businesses is considering using Claude with it. Before adding anything, he checks whether the available tools mention companies, users or sign-in state at all.

The tool list of the freee plugin for Claude, shown in its Claude marketplace listing, has 13 entries. Six carry the `freee_api_` prefix. The remaining seven are:

```
freee_auth_status
freee_clear_auth
freee_current_user
freee_server_info
freee_list_companies
freee_get_current_company
freee_set_current_company
```

Three of the seven names refer to companies: `freee_list_companies`, `freee_get_current_company` and `freee_set_current_company`. Two contain `auth`, namely `freee_auth_status` and `freee_clear_auth`. The last two are `freee_current_user` and `freee_server_info`. The accountant can compare this list with the page at claude.com/marketplace/plugins/freee-connector, where all 13 names of the freee plugin's tools appear.